The description of "The expanding toolkit," a Code w/ Claude 2026 session, makes a claim about where certain capabilities now sit. It says that over the preceding year, capabilities that once required heavy scaffolding moved into the model. The description names four: reliable tool use, context management, writing and running code, and computer use. It closes the list with "and more," so these four are examples rather than the full set.